An online-course admin tool fires all of Claude's requests from a reply at the same moment with `asyncio.gather`. Sometimes enrolling a student fails because the course is still being created. The developer has started writing a retry queue for these collisions.

With parallel tool use in the Messages API, a simpler response exists. When calls run concurrently and one fails because its prerequisite hadn't completed, return that call's `tool_result` with `is_error: true` and the natural error message:

```json
{
  "type": "tool_result",
  "tool_use_id": "toolu_02",
  "is_error": true,
  "content": "Course does not exist."
}
```

Send it in the same user message as the successful course-creation result. The tool's model, `claude-opus-5-6`, reissues the enrollment call on its next turn. The `tool_use_id` ties the error to the call that failed. Running the batch sequentially and stopping at the first failure is also valid for tools with ordering dependencies.